**When ultrareview says my change is too big, how do I tell what the limit is and which files are responsible? Is a PR treated differently?**

Claude Code's refusal lists your diff's size, the limits in effect, and the files with the most changed lines:

```text
Diff is too large for ultrareview: 812 files, 96,410 lines changed (limits: 500 files, 8,000 lines). Largest files: package-lock.json (41,904 lines), dist/bundle.js (18,210 lines), src/generated/api.ts (9,876 lines). Pass a closer base branch (`/code-review ultra <branch>`) to narrow the scope, or split the change.
```

Here the limits are 500 files and 8,000 lines; read your own message for the ones in effect. Versions before v2.1.216 printed only raw diff statistics. Pull requests face the same limits, with a message that starts `PR #<N> is too large for ultrareview` and gives the PR's file and line counts.